**claude-tag-plugins and the Contributor License Agreement**

The GitHub repository anthropics/claude-tag-plugins holds plugins for @claude that connect the agent to common SaaS services. Each service is packaged as its own plugin, so a workspace can connect exactly the services it uses. According to the repository's CONTRIBUTING.md, a pull request cannot be merged until its author has signed Anthropic's Contributor License Agreement (CLA). The first time a contributor opens a pull request, the CLA bot leaves a comment on it with instructions.